# Decision guide: which Claude Desktop session type has my skills and plugins?

The Code tab of Claude Desktop can run Claude Code in several environments, and each one finds skills and plugins (packages of skills, agents, hooks, MCP servers, and LSP configurations) differently. Pick the session type with these differences in mind.

**Choose a local session** to use the personal skills in `~/.claude/skills/` on your computer together with the skills enabled for your claude.ai account. Plugins that your organization manages centrally work here as they do in the Claude Code CLI. If the organization sets `disableSideloadFlags`, local sessions don't load the claude.ai account skills, and the desktop app withholds some of the managed plugins.

**Choose an SSH session** knowing that personal skills come from the remote host. The session reads `~/.claude/skills/` in that host's home directory and not the copy on your machine. The plugin browser opens as in a local session: click **+** next to the prompt box and select **Add plugins**, or **Plugins** followed by **Browse plugins** (**Manage plugins** if that entry is missing).

**Choose a cloud session** when the skills you need are enabled on your claude.ai account, because they replace `~/.claude/skills/` there. Of the three plugin scopes (user account, project, and local-only), plugins installed on your computer at user or local scope don't reach cloud sessions.

**Avoid a WSL session** for any task that depends on a plugin, since WSL sessions have no plugin support.